**"No such file or directory" for `/etc/synthetic.conf`. Did I break something?**

*Total beginner, prepping a Mac for memory stores with a self-hosted Claude Managed Agents worker (beta). I ran `cat -et /etc/synthetic.conf` and got that message.*

Nothing is broken. That message, or no output at all, means you can add the `mnt` line that defines the `/mnt` link. The append command creates the file when it's absent. Run it once only:

```bash
printf 'mnt\tSystem/Volumes/Data/mnt\n' | sudo tee -a /etc/synthetic.conf
```

A different case arises when the file has content. `cat -et` marks each line end with `$`, and if the final line lacks one, end it before adding yours:

```bash
echo | sudo tee -a /etc/synthetic.conf
```